Cyera Agent Guardian is a Claude Marketplace listing from Cyera, announced by Anthropic on November 4, 2026 as one of the products for securing code and systems. It inventories Claude deployments, governs permissions before Claude runs, and enforces policy on prompts, files and tool calls. Anthropic adds that it helps teams test those controls through red teaming, meaning simulated attacks.